**Claude Tag changes in the Claude Code 2.1.284 changelog**

Claude Tag, in which people @mention Claude, received model family choices in the Claude Code 2.1.284 changelog. An option such as "Opus (latest)" can be set for a thread, a channel default or a user's DM, and the choice follows the newest model in that family. The same changelog altered the private sign-in notice: Claude posts it at every @mention from someone who hasn't connected their Claude account, instead of going quiet after the first.